Ravi runs a coding-practice site where an Agent SDK agent writes and edits files for each exercise. Nothing needs to outlive the session, and he has been deleting leftovers with a cleanup script that sometimes misses files.

`tmpfs` mounts fit an ephemeral workspace like this in a Claude Code or Agent SDK container. A `tmpfs` mount lives only in memory and is cleared when the container stops, so no cleanup step is needed:

```bash
docker run \
  --read-only \
  --tmpfs /tmp:rw,noexec,nosuid,size=100m \
  --tmpfs /workspace:rw,noexec,size=500m \
  agent-image
```

This command pairs the `--read-only` flag with two writable mounts, `/tmp` at `size=100m` and `/workspace` at `size=500m`. Because their contents vanish with the container, work that Ravi later wants to keep needs a different option: an overlay filesystem for changes he reviews first, or a dedicated volume for fully persistent output.